Zapier's connector for Claude lists two of its job categories as "Messages" and "Finance and ops." Under messages, it covers Gmail, Outlook, Mailchimp, Slack, Teams, Telegram, Discord, Twilio, SMS, and WhatsApp. Under finance and operations, it covers QuickBooks Online, Xero, Stripe, Shopify, Square, and Jobber. Both categories belong to the actions that a user can take right away from chat.